**Briefing: Monitoring Boards and Stopping Rules in the Clinical Trial Protocol Skill**

*Subject.* How Anthropic's clinical-trial-protocol skill, in the anthropics/life-sciences repository, handles the data and safety monitoring board (DSMB) or safety monitoring committee (SMC) in protocol Section 10.6, for drug and device studies alike.

*Triggers.* The skill lists a board as required when a study is high-risk (its endpoints involve mortality or morbidity), involves serious toxicities or vulnerable populations, is blinded with interim analyses, is large and multi-site, or is NIH-funded, the last on a risk-based footing. Low-risk studies, short ones, and small ones with internal monitoring do not require a board.

*Composition and meetings.* A DSMB has 3-7 independent experts, covering clinical, biostatistician and ethicist roles, and works under a formal charter. The protocol picks a quarterly, semi-annual or annual schedule. Closed sessions see unblinded data, and open sessions see blinded data.

*Mandate.* The board reviews unblinded safety and efficacy data, weighs benefit against risk, evaluates the stopping rules and recommends that the study continue, be modified or be terminated.

*Stopping rules.* Three types are defined. Safety rules respond to excess serious adverse events (SAEs), specific Grade 4 toxicities or deaths above a threshold; the SAE and toxicity thresholds are placeholders to be filled in for each study. The futility rule applies when conditional power is below 20%. The efficacy rule applies when results cross a pre-specified boundary.

*Without a board.* Oversight falls to internal monitoring by the medical monitor or sponsor, periodic safety review and the institutional review board's continuing review. Section 10.5 gives the medical monitor, where one is appointed, the job of evaluating stopping rules when no DSMB exists. That role also covers safety oversight, SAE review and causality, dosing decisions, protocol questions, safety report assistance and emergency unblinding authority.